A marketing agency's writers open a competitor's site through Claude every day, but the platform engineer doesn't want coding sessions fetching from it. In Claude Desktop on third-party (3P), a single-site entry in `disabledBuiltinTools` also reaches the Claude tab from version 20.24353.0, so he limits it to Code sessions by writing it as an object with `surfaces`:

```json
[{ "tool": "WebFetch(domain:example.com)", "surfaces": ["code"] }, "mcp__none__none"]
```

He keeps one plain name in the list, here `mcp__none__none`, which matches no tool. Without it, a version earlier than 19.9903.0 would turn off every built-in tool; those versions also skip the object itself.

The object must not go into a Claude apps gateway configuration, because the gateway doesn't start with such an object in it.